A compliance manager at a regional lender spends Monday mornings clicking through agency websites, hoping to spot the two or three notices that matter among dozens. She wants something to do the first sweep and hand her a summary.

Reg Monitor (`reg-monitor`), a Claude Managed Agent template in Anthropic's claude-for-legal GitHub repository, covers that sweep in four steps. It checks regulatory feeds on a schedule. It filters items by the deploying team's materiality threshold, the team's own setting for how much a change matters. For items classed as always material, it runs a quick gap check against the team's policy library. Then it writes a digest.

Like the repository's other Managed Agent templates, it is a cookbook rather than a product: her platform team must adapt it to their systems. Digest items remain screened leads for a licensed attorney to judge.